**Q:** Am I right that the Claude 3 models sat behind both the chat and the custom commands in Sourcegraph's Cody?

**A:** Yes. Anthropic's case study on Sourcegraph called the Claude 3 model family integral to both features of the Cody AI coding assistant. The chat feature lets developers ask questions and receive answers related to their entire codebase, which the case study said helps them resolve issues quickly and understand complex code interactions. Custom commands let developers ask Cody to perform specific tasks, with refactoring code and generating documentation given as the examples.